**Editing CLAUDE.md and auto memory from Claude Code**

After checking context usage with `/context` in Claude Code, you may decide that a CLAUDE.md file or the auto memory needs revising. These files are part of what Claude Code loads at startup, so their contents take up space in the context window before your first prompt. To bring them up and change what they say, run the command built for opening them:

```
/memory
```